"Are we sending a cease-and-desist (you're asserting) or triaging one we received (you're defending)?" Claude is instructed to ask this question once, and then proceed in the chosen mode, when a user types the bare command `/ip-legal:cease-desist` without a flag. A user avoids the question by passing `--send` or `--receive`, optionally followed by context, a counterparty, or a path to the incoming letter. That argument pattern and fallback question come from the `cease-desist` skill of the IP Counsel plugin, `ip-legal`, in `anthropics/claude-for-legal`.